Mei has just rolled out a new build of her team's LLM gateway and wants to close the ticket about Claude Code in auto mode. She ran `claude --permission-mode auto` on v2.1.345 or later and asked Claude to run a shell command. The command ran, and the **Auto mode server** row in `/status` read `Enabled` both before the first prompt and after the reply.

That result means the gateway is returning `safeguard_results`, the response field that auto mode's server-side checks need. Two items remain open. The test covers streamed responses only, so Mei has to check separately how the gateway handles the same fields in non-streaming responses. To check tool-use IDs as well, she compares a logged request and its response on both sides of the gateway and confirms that the `tool_use` IDs match.